**Q: Straight from first draft to testing? My Claude-written Agent Skill looks finished.**

Give it two editing passes first, both with Claude A, the instance that wrote the draft. Pass one is for conciseness: look for explanations Claude doesn't need and have them removed, with a request like "Remove the explanation about what win rate means - Claude already knows that." Pass two is for information architecture, meaning how the content is organized: "Organize this so the table schema is in a separate reference file. We might add more tables later." With both done, move on to testing with Claude B, a fresh Claude instance that has the Skill loaded, on related use cases.